Zoom MCP servers are not required to start getting help with a Zoom integration from Claude's Zoom plugin, because the bundled skills work on their own. Giving Claude access to the bundled servers adds to that baseline, and "supercharged" is the word the plugin's README uses for the result. The servers come from `.mcp.json`, and the file that describes the connectors is `CONNECTORS.md`, both inside `partner-built/zoom-plugin`.